Even with a required tag, one kind of chat is reported with no value every time. A finance analyst who reviews chat and session tags in the Usage and Cost Analytics API on Claude Platform (a beta, header `analytics-usage-cost-2026-08-24`) should expect its spend among the rows with a `null` `tags.claude_apps`. That kind is the incognito chat, which belongs to the wider group of chats and sessions that had no value for the tag.